Harmony + scVI is an alternative for cross-system integration offered in the sysVI reference of the scvi-tools skill in Anthropic's bio-research plugin, which says combining methods can work well. PCA runs first, and Harmony, imported through `scanpy.external`, provides the initial alignment on the `system` label. Afterward there are two options: train scVI on the Harmony-corrected embedding, or use the Harmony representation directly.

```python
import scanpy.external as sce

sc.pp.pca(adata)
sce.pp.harmony_integrate(adata, key="system")
```